**Worked example: two jobs for two Factory Droids**

Droids are the AI-powered systems that Factory builds to automate software development work. They analyze codebases, make decisions and carry out tasks with minimal human intervention, covering code review and documentation as well as end-to-end coding such as refactors, migrations and feature requests. The two situations below show how Anthropic's Factory case study describes a pair of them working.

**Situation 1: a ticket is waiting to be implemented.** A team has a bug fix recorded in its project management system, for example Jira or Linear. This is work for the Code Droid.

1. The Code Droid takes the ticket from the project management system.
2. It works on the task.
3. It creates a pull request that implements the fix.

The same sequence applies when the ticket asks for a feature instead of a fix. The Code Droid is powered in part by Claude, and Factory's own technical report, which the case study cites, showed it delivering state-of-the-art performance on software engineering benchmarks.

**Situation 2: a pull request is waiting for review.** An engineer has proposed changes, and colleagues need to understand them. This is work for the Review Droid, which is powered by Claude and automates the code review process. Once deployed, it does four things:

1. It analyzes the pull request.
2. It provides contextualization.
3. It leaves inline comments.
4. It helps other reviewers understand the changes.

The pull request plays a different part in each case. For the Code Droid it is the output, and for the Review Droid it is the input. The case study says both Droids dramatically reduce the time engineers spend on routine tasks, so that they can focus on higher-level problem-solving.